**Set `ANTHROPIC_DEFAULT_MODEL=haiku` and nothing changed. Why?**

`haiku` is one of the values Claude Code ignores for that variable, which itself requires v2.1.236 or later. Claude Code disregards `ANTHROPIC_DEFAULT_MODEL`, and the Default option resolves as if you hadn't set it, in these cases:

- It is set to `default`, `inherit`, `opusplan`, or `haiku`.
- The `enforceAvailableModels` setting is on.
- Your organization's model restrictions exclude the model.
- The model isn't available to your account.

The restriction case has one nuance. If you set the variable to `opus` or `sonnet` and your organization excludes version 5.6 of that model, Claude Code can use the newest allowed version instead. To start on Haiku, launch with `claude --model haiku` or set the `model` field in a settings file.